**Estimating the effort of going fully custom**

A video post-production house wants tighter control over how its clip-tagging agent's jobs are picked up than the ready-made tools give. The tech lead must size the work of writing that component from scratch.

Claude Managed Agents (beta) allows it: a custom self-hosted worker calls the Environments Work endpoints directly. In exchange, it takes over whatever the SDK workers do. The estimate should include acknowledging each work item, sending heartbeats, downloading the agent's skills, running only the tool calls the session's permission policy allows, returning the results as events, and stopping the item at the end. That list is not exhaustive.

For the full picture, read the existing worker source. It sits in `src/anthropic/lib/environments` in the `anthropic-sdk-python` repository, `src/lib/environments` in `anthropic-sdk-typescript`, and `lib/environments` in `anthropic-sdk-go`. These implementations are the reference for a hand-written worker.